**Q: If a work order shows up on three rows, how many duplicates does data-consolidate in Claude for Manufacturing report?**

It depends on how many of those rows collide at the tab's grain, the set of fields that should be unique together (on `production_output`: production work order, shift and production day). The skill tells Claude to count a duplicate key by the colliding rows, taken from the query, and to state two numbers: how many rows the key has and how many collide. In the illustrative case from its `mismatch-classes.md` reference, WO-88201 has three rows. Two of them, 509 and 480 good, are both on the 07:00 shift and form the duplicate. The 95 on the 23:00 shift is its own shift. That key has three rows, of which two collide.